A team that has already documented its positions on AI use does not have to rate every scenario during setup of Anthropic's ai-governance-legal plugin (claude-for-legal repository). It can supply a use case registry, an AI policy or an approved/prohibited tools list, either pasted in or by file path, and the positions are extracted from it, with covered scenarios left out. Answering 'no' leads to the scenario walk-through instead. This check opens the 4-5 minute Part 3, "Use case registry and red lines," of the cold-start-interview skill.